# Questions and Answers: How DoorDash Spots Talent That Thrives with AI

These answers come from an Office Hours interview in which Boris Cherny, creator of Claude Code at Anthropic, spoke with DoorDash co-founder and CTO Andy Fang.

**Did DoorDash bring AI into its coding interviews?**
According to Cherny, it did so pretty early. He said he thought DoorDash had started using AI in coding interviews before even Anthropic did. He raised the point while asking how Fang finds people who succeed in this environment and enjoy experimenting.

**How does DoorDash identify those people?**
Fang described the company's mindset as giving people the tools and seeing who ends up naturally picking them up. On the technical side, he said, DoorDash had found people who naturally became power users.

**What do the strongest adopters have in common?**
They are having fun. Fang used the phrase "AI-pilled" for the most enthusiastic adopters, and said their enthusiasm spills over to their peers, so that leaders hear about them through places such as Slack channels. For that reason he said it had not been that hard to find a champion, DoorDash's word for a person who leads AI use in a domain, especially on the non-technical side.

**What did Fang tell new graduates?**
His encouragement was to stay curious and play around with the tools. He remarked that new grads are picking this up quickly in a lot of ways.

**Why does DoorDash want new-grad talent?**
Fang said the company is excited about people who have grown up with this paradigm of working. Such people, he said, can surprise DoorDash with ways of using technology that it did not previously think possible.